The law-student plugin's `cold-start-interview` skill, in Anthropic's claude-for-legal repository, tells Claude to pause for real answers. If a question needs more than a quick tap, Claude says "This one needs a typed answer — I'll wait." and holds the next question until the student responds. For uploads (syllabi, outlines, graded essays, old exams, MBE sets), the student may paste the contents, share a file path or say "skip for now." A skipped upload is flagged as a gap in the practice profile, the configuration the interview writes.